**Q: Some of our Slack members never linked a Claude account. If they DM Claude one-on-one, who gets charged?**

The charge can land on your organization. In Claude Tag, which runs on Team and Enterprise plans, a one-to-one DM from a member who hasn't connected a Claude account can bill to the organization and draw from its usage balance, the amount that an Owner funds. This arrangement lasts only for a limited time, so don't plan on it as permanent. It differs from the case of a member who has connected an account: that person's one-to-one DMs run on their own Claude account and bill to their seat.